One constant, `PAGE_SIZE = 500`, is shared by every list call in a telecom operator's admin console. Its author wants to know whether that value suits plugins, versions, shares and marketplaces alike.

It does not. On the list endpoints of the Plugins API for Claude Enterprise organizations, `limit` sets the most rows a page can return, and its maximum depends on the resource:

| List | Maximum `limit` |
| --- | --- |
| Plugins, installation settings, shares | 100 |
| Versions, marketplaces | 1,000 |

So 500 is within range for versions and marketplaces only, and the console needs a size per resource. When `limit` is omitted, it defaults to 20, and its minimum is 1.

Every list is ordered newest first. A widget that shows a plugin's most recent version can ask for a single row:

```http
GET /v1/organizations/plugins/{plugin_id}/versions?limit=1
```